**Once triage is done, the incident-response skill in the Engineering plugin moves straight to mitigation and leaves the messaging until the end, doesn't it?**

No, communication comes before mitigation. In the incident-response skill of Anthropic's Engineering plugin, Phase 2 is Communicate and Phase 3 is Mitigate. During Communicate, an internal status update is drafted, customer communication is drafted if it is needed, and a war room and an update cadence are set up. Mitigate follows with three tasks of its own: documenting the mitigation steps taken, tracking a timeline of events, and confirming resolution. Triage precedes both as Phase 1, and the workflow ends with Postmortem as Phase 4.